A script that finds Safety Case files at `review-cases/` on Amazon S3 needs a different path on Google Cloud Storage. There, a bucket set up with the Claude Console's Terraform file puts your Anthropic organization ID first in each path, giving `<organization ID>/review-cases/`. On either provider, the bucket that holds these investigation requests for Claude Platform's Enterprise Frontier Safeguards (beta) is called the Case bucket, and you pick it under **Safety Case and Transcript storage**.